Omar moved twice in five years for construction work. When he links his medical history to Claude, the list of health systems found automatically leaves out the orthopedic clinic that treated his shoulder.

The setup flow of the HealthEx connector handles this gap with the Add a Provider option, which follows the step of logging in to the automatically found systems. Omar searches for the name of a clinic or health system where he received care. The ones closest to him appear at the top of the results. He selects the right one and logs in, and he repeats that login for every provider he adds. He can add as many as it takes to build a complete set of records, then review the list and click Access Records.

The connector is available to Claude Pro, Max, and Ultra users in the United States.